Each morning, the same agent should gather news on a topic from the web. Work like this repeats on a timetable that a cron schedule can express. Claude Managed Agents, the beta product that runs Claude autonomously in a managed environment, handles recurring agent runs of this kind with a feature called scheduled deployments.